**Case Study: Updating 400 Configuration Files With Claude**

A team has 400 configuration files in a GitHub repository. Each file needs the same update, and each update takes several calls to the model with tools. The team compares two builds on Claude Platform.

**Build A: the Messages API from Go.** The program loops over the files and creates a tool runner for each one. The tool runner is the beta helper in the Anthropic Go SDK that runs Claude's tool calls automatically.

```go
message, err := runner.RunToCompletion(context.Background())
```

This call continues until Claude produces a final response for that file. It returns a `*BetaMessage`, whose `Content` is `[]BetaContentBlockUnion`.

**Build B: Claude Managed Agents.** A large job that repeats one step over many items can also be built on Managed Agents. The team notes both trade-offs. The input has to be supplied by uploading the files or by mounting a GitHub repository, and mounting suits files that already live on GitHub. Managed Agents is also in beta.

Because 400 files is work that fans out, Build B would use dynamic workflows, in which many agents work through a job's pieces in phases. Tokens are used by every agent in the run, so the session must have a budget. The amount is expressed in cents, so "500" is $5.

**A precondition for Build B.** Managed Agents is not available on every platform, so the team confirms that its platform has it before planning further.

**If the project were an agent.** The batch update can go either way. For building an agent, the starting point is different: Managed Agents is the default surface, subject to the same availability check.